**Tool reference: CREparser Deal Review**

CREparser Deal Review is listed in the Claude marketplace on claude.com as a connector that can be added to Claude, offering cited reviews of rent rolls, T12 operating statements, offering memoranda (OMs), loans and leases. The tool names in its listing fall into groups by prefix.

**General document and account tools** start with `cre_`:

```
cre_account
cre_combine_pdfs
cre_delete
cre_open_upload
cre_prepare_upload
cre_read_document
cre_read_pages
cre_search_text
```

**Lease and loan tools** use names ending in `_abstract`, with one additional lease tool for templates:

```
lease_save_template
lease_show_abstract
lease_validate_abstract
loan_show_abstract
loan_validate_abstract
```

**Paired tools** cover five further document types, each with a show tool and a validate tool:

```
om_show         om_validate
rentroll_show   rentroll_validate
t12_show        t12_validate
estoppel_show   estoppel_validate
cam_show        cam_validate
```

The listing also names `billing_validate`.

Two naming patterns are worth keeping apart. For offering memoranda, rent rolls, T12s, estoppels and CAM (common area maintenance) documents, the name is just the prefix plus `show` or `validate`, as in `t12_validate`. For leases and loans, the word `abstract` follows the verb, as in `loan_validate_abstract`. Only the lease group includes `lease_save_template`; the loan group consists of its show and validate pair.